**Two branches for a status badge**

For her fintech team's settings page, Mei is coding a badge that turns green or red after someone checks whether traces can be delivered. She needs to know how many outcomes to handle and where the explanation for a red badge comes from.

The Claude API's telemetry destination test, `POST /v1/organizations/telemetry_destinations/{destination_id}/test`, returns a `result` field with two possible forms:

- `TelemetryDestinationTestSuccess`, with `type: "success"`, when the destination answered the test span with a 2xx status.
- `TelemetryDestinationTestFailure`, with `type: "failure"`, in every other case. The test span was not delivered, and the `error` string holds the reason.

Mei branches on `result.type`. Green goes with `success`, and red goes with `failure`, showing `result.error` beside it. Both forms arrive in an HTTP 200 response, so the status code cannot choose the colour.